`schema_enforcement_failed` is a value of the `stop_reason` field in Claude Messages API responses. It occurs in rare cases, when the output doesn't match the schema that you provided. The handling has two parts: discard the response, and don't run any tool calls that it contains. The value comes in a successful response, so code finds it by checking `stop_reason`.